`claude_artifact_invite_id` is the tagged ID of an email invitation to a Claude artifact for someone outside the organization. In the Compliance API activity feed (`GET /v1/compliance/activities`), the value on a `claude_artifact_invite_created` activity is repeated on the `claude_artifact_invite_accepted`, `claude_artifact_invite_role_updated` and `claude_artifact_invite_revoked` activities for the same invitation. Re-inviting the same address later also reuses the ID, with one exception: that reuse does not apply if the invitation was accepted with an account that has a different address.